Playtesting is over at a board-game publisher, where an agent spent a week checking rulebook drafts. The developer now wants to remove both the working conversation and the setup it ran on, and wonders what each removal call needs.

Claude Managed Agents calls the conversation a session and the setup an environment. The Claude PHP SDK deletes each one by its ID through the `beta` namespace:

```php
$client->beta->sessions->delete($session->id);
$client->beta->environments->delete($environment->id);
```

The two calls look alike, but the second carries a condition: an environment can be deleted only when no sessions reference it. If other sessions at the publisher still point to the same environment, `$client->beta->environments->archive($environment->id)` is available. It makes the environment read-only and lets existing sessions continue.